**Which Claude plans get Enterprise Managed Auth? And can any connector listing be shown as supporting it?**

Enterprise Managed Auth (EMA) for connectors is available on two plans: Claude Team and Claude Enterprise. It is the feature that lets an organization connect its users to an MCP server automatically, without an OAuth consent screen for each user, once an administrator has set it up.

Not every listing can carry the mark. Anthropic marks only Verified listings in the connector directory as supporting EMA, and listings that are marked this way show the label **Auto-connect**. If you build a connector and want that label, your directory listing has to be a Verified one, and declaring support on the listing is the final step of adding the feature.